**Whiteboard, drawing on shared content, breakout rooms: what does the Windows Zoom Video SDK delegate call these events?**

The Zoom plugin's Windows reference for `IZoomVideoSDKDelegate` groups them as whiteboard, annotation and subsession events. Whiteboard has `onUserWhiteboardShareStatusChanged` and `onWhiteboardExported`, which fires when an export completes and delivers the format, data and length. Annotation has `onAnnotationHelperCleanUp`, `onAnnotationPrivilegeChange`, `onAnnotationHelperActived` (spelled exactly that way) and `onAnnotationToolTypeChanged`. Breakout rooms are called subsessions, and their callbacks include `onSubSessionStatusChanged` and `onSubSessionManagerHandle`.

```cpp
void onWhiteboardExported(ZoomVideoSDKExportFormat format,
                          unsigned char* data, long length) override {
    // Called when whiteboard export completes
}
```